**Choosing where a Claude Desktop fleet goes after the admin console**

Taking devices off the Enterprise Admin Console is done by deploying a profile, and the destination decides which one. A fleet going back to configuration delivered by MDM or a bootstrap server gets the profile it used earlier, edited so that `deploymentMode` is `3p` and `disableDeploymentModeChooser` is `true`. A fleet heading to standard Claude Desktop gets a profile of standard Claude Desktop keys that names the new organization's ID in `forceLoginOrgUUID`. In either case, a key that restricts the deployment mode (or `forceLoginOrgUUID`) has to remain in place.